Can an admin who picked the wrong Google Cloud KMS key switch to another one later? Not after the key has been attached to a Claude Platform workspace, and not after it has been added to a Claude Enterprise organization. In both cases removal and replacement are unavailable. Deleting the key has a worse result, since the data under its protection is then beyond Anthropic's ability to recover. These rules apply to a customer-managed encryption key (CMEK) in either product.